Claude Tag, available in Slack as of Anthropic's AI-native SDLC playbook of August 21, 2026, makes Claude a member of channels such as incident channels under its own identity. Each new incident gets a first responder, anyone in the channel can guide the response, and the channel history adds to auditability. In the playbook's on-call pattern, Claude uses its MCP access to verify that the metric is back at baseline, confirms this in the thread, and writes the post-mortem to a version-controlled lessons file that future investigations can read.